A colleague asks which Claude models can run at effort `high`, and the only reference nearby is a spreadsheet copied months ago. The spreadsheet is a cached snapshot, so the better move is to ask the platform for live data: go through every model and inspect its `capabilities`. The Claude Models API supplies that data. With the Anthropic Python SDK and an SDK client named `client`:

```python
for m in client.models.list():
    if m.capabilities and m.capabilities.effort.high.supported:
        print(m.display_name)
```

Questions about thinking or structured outputs are answered the same way, using a different path under `capabilities`.